An aquarium-care agent once saved a note with a badly wrong salt measurement. The note was corrected, but the app's history view still displays the old figure. The developer wants that text blanked while the timeline continues to show who made the edit and when.

Claude Managed Agents (beta) offers RedactMemoryVersion for this. A memory version (`memver_...`) is an immutable snapshot of one mutation in a memory store, yet its contents can be cleared:

```
POST /v1/memory_stores/{memory_store_id}/memory_versions/{version_id}/redact
anthropic-beta: agent-memory-2026-07-22
```

Redaction empties four fields: `content`, `content_sha256`, `content_size_bytes` and `path`. It keeps the actor and the timestamps, so the history row still shows who and when. Because `path` is cleared as well, the view has to handle a row with no location. Redaction also works on an archived store. Sending `managed-agents-2026-04-01` alongside the memory header returns a 400.